**What is `/analyze-fx-carry` in the LSEG plugin actually for?**

It evaluates FX carry trade opportunities for a currency pair. The command is one of the workflows in the partner-built LSEG Financial Analytics Plugin, found in the GitHub repository anthropics/financial-services at `plugins/partner-built/lseg/commands/analyze-fx-carry.md`. It brings five kinds of information together for the pair you name: spot rates, forward points, the carry term structure (how carry varies across tenors), volatility risk and historical price context. The data comes from LSEG's FX pricing, forward curve, volatility surface and historical data tools, which the command combines into one analysis instead of leaving you to call each tool separately.